When an outside service expects fixed headers on each request, a Claude Tag Bundle can hold them as a credential that Claude Tag adds to a session's requests. If the session already sent a header with the same name, for example `Authorization`, the credential's header takes its place. This behavior belongs to the `bearer` auth type, represented by `BetaClaudeTagBundleCredentialBearerAuthParam` in the beta Update Bundle Credential endpoint of the Claude API.